Google BigQuery - Automations.app is a plugin listed in the Claude marketplace. Its listing describes four kinds of work: planning and reviewing GoogleSQL reporting, estimating what a query will cost, auditing metadata, and building reliable reports. The report types that it names are GA4 export, Search Console and ecommerce reports. GoogleSQL is the query language in which the reporting that the plugin plans and reviews is written.